**Q: Eval harness is built and the budget is approved. Before I start benchmarking Claude models at different effort levels to lower our bill, is there anything I should do first?**

Yes: audit the prompt and request configuration you already have. In an eval-driven cost-reduction search on the Claude API, that audit comes before the model × effort search, which compares model tiers at different effort settings. Dated prompt content and legacy request parameters corrupt every comparison made afterward, so numbers collected before the cleanup can't be trusted. The audit is cheap, you run it once, and it removes noise from everything that follows. Finish it before taking any measurement you intend to keep.